A conversation on the Claude Messages API can lose some or all of its prompt cache partway through if the effort level is switched at the top level of the request. The loss is silent and can appear as a cost regression. The cause is that the rendered prompt depends on this setting, known as top-level effort, so a mid-conversation change to it can invalidate what was cached.